**Q: I'm new to sessions in the Claude API beta, so bear with me. It looks like adding a resource to a session and listing the session's resources use the very same URL. Have I got that right, or did I misread something?**

You read it correctly. Both beta endpoints share the path `/v1/sessions/{session_id}/resources`, and the HTTP method decides which one you call. A POST to that path is Add Session Resource, while a GET to it is List Session Resources.

```
POST /v1/sessions/{session_id}/resources   Add Session Resource
GET  /v1/sessions/{session_id}/resources   List Session Resources
```

Neither call has a `resource_id` in its path. The only placeholder to fill in is `session_id`, which identifies the session. The longer path that ends in `/{resource_id}` belongs to the get, update and delete endpoints.